"How many days to rewrite our calls?" asks the manager of a wedding seating-chart app. The prototype reaches Claude with a pasted secret, and the production version is supposed to use the company's AWS roles.

The requests need no redesign. Claude Platform on AWS, the Anthropic-operated offering accessed through an AWS account, supports two authentication methods. The primary one is AWS IAM with Signature Version 4 (SigV4) request signing, and the other is API key authentication. Both use the same base URL and the same request format, so the endpoint address and the request bodies from the prototype carry over. The credential is what changes. For SigV4, the team configures AWS credentials with a method the SDK supports. The prototype's API key reaches the client through `ANTHROPIC_AWS_API_KEY` or, in Python, the `api_key` argument.